**Worked example: a holiday promotion for an online shop**

Suppose a small online shop wants a holiday email and has no consistent email design yet. This example follows one possible order through the skills of Email Template Design – Automations.app, a plugin in the Claude marketplace. The plugin includes 13 skills for template design, accessibility, QA (quality assurance) and export, and three of them are used here.

**First, the brand system.** The shop starts with `email-brand-template-system`. The result is a reusable brand email design system, containing color and typography tokens (named design values), text and image rules, and documented template variants.

**Second, the campaign.** A holiday message falls within the range of `campaign-html-template`, which makes responsive templates for holiday and seasonal emails as well as for announcements, launches and promotions. The skill is described as working without fabricating offers, dates or urgency. If the email is to mention a discount or a closing date, the shop gives the real ones.

**Third, the handoff.** With the template finished, `email-template-export` packages the work. The package covers:

1. the HTML email templates
2. plain text
3. token mappings
4. an asset inventory, meaning a list of the assets involved
5. instructions for reuse or for custom HTML import

On the question of signing up, the plugin's marketplace listing is specific: "No account is required to create or export HTML." That statement covers both the creation of the holiday template's HTML and its export in the last step.